**Q: Just confirming something in our Zoom Virtual Agent web integration: calling `updateUserContext()` isn't a required part of the lifecycle, is it?**

That's correct. The virtual-agent skill in the Zoom plugin for Claude lists it as an optional step, worded "Optionally refresh user variables via `updateUserContext()`." Its job is to refresh user variables. In the six-step web lifecycle it is step 5, placed after the control calls (`open`, `close`, `show`, `hide`, `endChat`) and before the final step of removing listeners during page teardown. The skill also includes `updateUserContext()` among its eight web methods for Zoom Virtual Agent, where it is written with no arguments between the parentheses.